**The redirect URI and its risk**

Farah reviews changes to Microsoft Entra app registrations at a software vendor. A colleague wants staff to connect Claude in Excel with their Office work accounts and has requested a new entry.

Microsoft sign-in for the Claude for Microsoft 365 add-in, managed from the Enterprise Admin Console, needs a Single-page application platform in the Entra app registration with this redirect URI:

```text
brk-multihub://pivot.claude.ai
```

Farah should weigh a warning before approving. Another Claude organization that a member authorizes can request the member's tokens from any of the company's Entra apps that has this URI, and send them to its own address. That covers ID tokens, and access tokens for Azure AI or other APIs that the app has consent for. Tenant restrictions, which block unapproved organizations, limit this only for traffic through the company's proxy. Sideloading should be restricted before the URI is added.